Anyone who needs a real-time dashboard is advised to consider connecting to a BI (business intelligence) tool, because a dashboard delivered as a fully self-contained HTML file captures its data at a single point in time. Such a file can be shared with anyone simply by sending it. Both points describe the output of `/build-dashboard`, a command in Anthropic's data plugin from the knowledge-work-plugins repository, and come from the tips in its build-dashboard skill.